`scripts/render_all.sh` is the render script of the k12-lesson-differentiation skill in Anthropic's anthropics/k12-teacher-skills repository. On the skill's Word path, where each document is delivered as a Word file, Claude runs it once, in the same turn, to render all four Word documents:

```bash
bash scripts/render_all.sh differentiation.json "$OUTPUT_DIR"
```

The first argument is the `differentiation.json` file, and the second is the output directory that receives the rendered files.